**I volunteer at a food bank and also run a small bakery. Does Claude Academy have AI training for organizations like these?**

It has one AI Fluency course for each. For the food bank, take "AI Fluency for nonprofits", which has 9 lessons and 1 quiz and runs 4 hours. It covers research, writing, data analysis and organization-wide AI adoption. For the bakery, "AI Fluency for small businesses" has 8 lessons and 1 quiz over 3.5 hours, and it helps owners and staff with everyday tasks like research, customer data and operations. Both courses use the 4D Framework (Delegation, Description, Discernment and Diligence), and both aim to keep the work true to your mission and values.